**Showing users the next run of a scheduled agent**

An app that displays "next run" for a scheduled agent does not have to work the time out from the cron expression. In the Claude Managed Agents beta, the response from creating the deployment (`client.beta.deployments.create` in Python and TypeScript) already contains the next fire times. It also includes the deployment's `status` and a `paused_reason`. The fire times are found at `schedule.upcoming_runs_at`.